Students using a history tutoring app ask about long primary texts, which a Java tool fetches for Claude. The developer knows the text should be cached for the API calls that follow and needs the exact builder chain.

Under the beta tool runner of the Claude Java SDK, the helper that runs tools and loops on Claude's behalf, prompt caching is set on a text block inside the tool's returned content. Setting it on the enclosing `tool_result` block is not currently supported. With `largeResult` as the fetched string, the tool's function ends with:

```java
return BetaToolResultBlockParam.Content.ofBlocks(List.of(
    BetaToolResultBlockParam.Content.Block.ofText(
        BetaTextBlockParam.builder()
            .text(largeResult)
            .cacheControl(BetaCacheControlEphemeral.builder().build())
            .build())));
```

Read from the inside out, the text block carries the cache marker, `Block.ofText` wraps it, and `ofBlocks` takes the list.